**A map of Sentry API paths by prefix**

Most endpoints in the Sentry API reference of the `sentry-api` skill, part of Anthropic's claude-tag-plugins repository, sit under one of three prefixes. `{org}` and `{project}` are slugs.

**Under `/api/0/organizations/{org}/`**
- `eventids/{event_id}/` takes an event ID and resolves it to a project and an issue.
- `teams/` lists teams on GET and creates one on POST from `name` and `slug`.
- `members/` returns org members with roles, whereas `users/` returns members with linked team info.
- `stats_v2/` needs two parameters on every call: a repeatable `groupBy` (`project`, `outcome`, `reason`, `category`) and a `field` (`sum(quantity)` or `sum(times_seen)`). It also accepts `interval`, either `1h` or `1d`, and `category`, one of `error`, `transaction`, `attachment`, `replay`, `profile` or `monitor`.
- `releases/{version}/commitfiles/` lists the files a release changed.
- `releases/{version}/deploys/` supports GET and POST, the POST body being `environment`, `name`, `url`, `dateStarted` and `dateFinished`.
- `releases/{version}/files/` stores source maps and debug files, and uploads to it use `multipart/form-data`.

**Under `/api/0/teams/{org}/{team}/`**
A single team is read, updated or deleted here with GET, PUT or DELETE. `members/` shows its membership, and `projects/` covers the projects assigned to it through GET and POST. The team collection and the individual team therefore use different prefixes.

**Under `/api/0/projects/{org}/{project}/`**
`stats/` returns the project's event counts and is marked as the legacy stats endpoint.